An auction house's PHP back end calls one Claude API address for which the client library offers no method. The developer wrote a separate HTTP routine for it and now maintains a second copy of the key handling and retry logic.

`$client->request(...)` in the Anthropic PHP SDK replaces that routine. It sends a request to an undocumented endpoint while keeping the client's authentication, retries and other features. The named arguments are `method`, `path`, `query`, `headers` and `body`, with the last three given as arrays:

```php
$client = new Client();

$response = $client->request(
    method: 'post',
    path: '/undocumented/endpoint',
    query: ['lot' => '42'],
    headers: ['useful-header' => 'interesting-value'],
    body: ['hello' => 'world']
);
```

The path and values shown are placeholders for the real ones. The call goes through the same client that handles `$client->messages->create(...)`, so the duplicated key and retry code can be deleted.